Two attempts are required before a clinic student sees a model paragraph, and then only for the section they are stuck on, in one mode of the `client-letter` skill from Anthropic's legal-clinic plugin (anthropics/claude-for-legal). The skill directs Claude to leave the letter to the student, respond with feedback, and use leading questions at sticking points. It also has Claude keep track of right and wrong elements, giving the supervisor a view of progress. The mode applies when the supervisor guide's `pedagogy_posture` is `teach`.